Students tend to write a note once and never open it again, a pattern that Matt Todd, Senior Engineer at Notability, calls "one touch." Closing that gap meant offering exam prep with no extra assembly or organizing on the student's part, drawing only on notes already taken. The result was Notability Learn, the note-taking app's AI study layer built on Claude. Marc Provost, Chief Product Officer, compared it to "a personal trainer" and said the aim was "removing as much friction as possible."